For bringing media in, the tool names are `import_media`, `import_drive_media` and `import-claude-motion-from-url`. For transcription and editing they are `transcribe_audio_video`, `prompt_project_agent` and `create_social_clips`, and for output they are `publish_project`, `export_transcript` and `export_timeline`. These nine tools appear in the Claude marketplace listing of a video and podcast editor that users direct from Claude, the Descript plugin.